Not every organization that builds sign-up from your connector can request its connector review through the Claude Console. (This beta feature places a **Continue with Claude** option in front of people who add your connector.) Where the Console organization's data settings stand in the way, the organization reaches out to Anthropic support. The settings that have this effect include a customer-managed encryption key, HIPAA readiness and zero data retention, and those three serve as examples, so don't read them as the full set.